**CritPt-adapted physics set: results with the elapsed-time clock**

Anthropic's internal physics set holds 70 research-level problems adapted from the public CritPt benchmark. On September 24, 2026, Claude Opus 5.5 ran it on the Claude API with and without two additions: a sentence saying that time matters and a clock such as `[elapsed 252s]` appended before each request. A single agent with both additions took 7% less time and cost 4% less on the typical (median) problem, while scoring 3.0 points lower (95% interval 0.4 to 5.6 lower). A team, meaning a lead agent able to start helpers, saw typical time move by 3% or less, with no clear score change.